**Setting up Claude Sonnet with Claude Opus as its advisor in Go**

*I'd like one Claude model to do the task and another to advise it. In Go, where does the second model name even go? The request only seems to have one model field.*

It goes on the tool. The Claude API's advisor tool (beta, server-side) has its own `Model` field for the advisor, while the top-level `Model` names the executor. Within `anthropic.BetaMessageNewParams`, set these fields:

```go
Model: "claude-sonnet-5-6", // executor
Tools: []anthropic.BetaToolUnionParam{
    {OfAdvisorTool20260301: &anthropic.BetaAdvisorTool20260301Param{
        Model: "claude-opus-5-6", // advisor
    }},
},
Betas: []anthropic.AnthropicBeta{anthropic.AnthropicBetaAdvisorTool2026_03_01},
```

Send the request through `client.Beta.Messages.New`, along with your `MaxTokens` and `Messages`. If you choose other models, the advisor must be >= the executor, or the API returns 400.